`DIR/index.md` is the file in the run directory where the `/math-proof:siege` skill of the math-proof plugin records every query, one line each. With `{Q}` as the query's stem, a line reads:

```
{Q} | status | abstract
```

The abstract is the first 300 characters of the worker's reply to the orchestrating session, not the contents of the answer file, and newlines in it are replaced by spaces. When a query is re-run, " | re-run: status | abstract" is appended to the same line, and the re-run's status becomes the one in force.